**claude-tag-plugins and its bigquery plugin**

claude-tag-plugins is Anthropic's GitHub repository of plugins for @claude. The plugins connect the agent to common SaaS services, and each service gets its own plugin, so a workspace can connect exactly the services it uses. One of them, bigquery, covers running SQL, listing datasets and tables, fetching schemas and managing jobs. It includes a skill called bigquery-api, and that skill's reference file `api.md` documents the endpoints of the BigQuery REST API.

```
bigquery/skills/bigquery-api/references/api.md
```